**Reading, changing or removing one Zoom Information Barrier policy**

Removing, changing or reading a particular Information Barrier policy through the Zoom Accounts API means putting the policy's ID into the path and choosing the matching HTTP method.

```http
DELETE https://api.zoom.us/v2/information_barriers/policies/{policyId}
PATCH https://api.zoom.us/v2/information_barriers/policies/{policyId}
GET https://api.zoom.us/v2/information_barriers/policies/{policyId}
```

In that order, the operation IDs recorded by the rest-api skill of the partner-built Zoom plugin (knowledge-work-plugins repository) are `InformationBarriersDelete` for removal, `InformationBarriersUpdate` for an update and `InformationBarriersGet` for retrieval by ID.